To look up a technical or governance decision in the Model Context Protocol (MCP) project, including what the Core Maintainers concluded on a Specification Enhancement Proposal (SEP), a reader checks two places: the SEP's pull request and GitHub Discussions labeled `notes`. Every decision is written up in one of them. Conversations approaching a decision are required to leave chat for a GitHub Discussion, because Discord does not count as the record.